**Q: I have several agent ideas and time for one. Does the Agent SDK workshop say how to tell a good one from a weak one?**

Anthropic's Agent SDK workshop (anthropics/agent-sdk-workshop) gives three criteria for the best agent to build:

1. **A human currently does the job.** That way you know what good output looks like.
2. **The data exists.** It sits in a doc, a database, an API or something else that the agent's tools can reach.
3. **There's a judgment call.** The job is more than retrieval: the agent has to weigh evidence and decide something.

Test each of your ideas against all three. The workshop's advice is that an idea which meets all of them is one you should build.